While testing a weather-alert agent on Claude Managed Agents, a developer pastes an API key into the chat, and the agent saves it to its cross-session notes. Overwriting the note does not settle the matter, because the earlier state of the file remains in the history.

Managed Agents memory stores (public beta) keep an immutable memory version for every change, and redaction scrubs content from such a version. Its intended uses are leaked secrets, PII and user-deletion requests. For a secret, delete the memory and redact each affected version. In the Python SDK:

```python
client.beta.memory_stores.memory_versions.redact(version_id, memory_store_id=store.id)
```

Over raw HTTP, under the `agent-memory-2026-07-22` beta header:

```
POST /v1/memory_stores/{memory_store_id}/memory_versions/{version_id}/redact
```

Keys should never go in a memory store, since memories are returned verbatim into later sessions. Vault `environment_variable` credentials are the place for them.